Priya runs product for an online tutoring company and dislikes that lessons happen in a window that looks like someone else's app. She wants video calls inside the tutoring site, in its own colors and layout, without operating media servers.

The Zoom Video SDK for Web fits that goal. The Zoom plugin, a partner-built Claude plugin in the GitHub repository anthropics/knowledge-work-plugins, includes a Video SDK for Web reference that describes the SDK as a way to build fully customized video applications in the browser. The division of work is what matters for Priya: the application runs on Zoom's infrastructure, while the developer controls the UI, the branding and the user experience. Her engineers would design the lesson screen themselves. The reference sits at `partner-built/zoom-plugin/skills/video-sdk/web/references/web.md` in that repository.